**Q: interview-prep skill, Anthropic HR plugin: what principles is it built on?**

Five interview design principles guide the interview-prep skill in the human-resources plugin of Anthropic's anthropics/knowledge-work-plugins repository. Interviews should be:

1. **Structured**, with the same questions for all candidates in the role.
2. **Competency-based**, with questions mapped to specific skills and behaviors.
3. **Evidence-based**, drawing on behavioral and situational questions.
4. **Run by a diverse panel**, since multiple perspectives reduce bias.
5. **Scored**, using rubrics and not gut feelings.

They support the skill's purpose of creating structured interview plans that evaluate candidates consistently and fairly.